**I'm writing a cleanup script that removes old memory stores through Amazon Bedrock, and I expected an empty body on success. Is there JSON I should be parsing?**

There is a body. A successful (200) response from the Claude API's beta Delete a Memory Store endpoint on Amazon Bedrock is a JSON object with three fields: `id`, `memory_store_id` and `type`. The example response uses placeholder values for the first two:

```json
{
  "id": "id",
  "memory_store_id": "memory_store_id",
  "type": "memory_store_deleted"
}
```

Your script can check that `type` equals `"memory_store_deleted"` to confirm the result of `DELETE /anthropic/v1/memory_stores/{memory_store_id}`. Make sure it selects the right stores first, because each deletion is irreversible.